**Message threads point to files instead of containing them**

A message thread holds files by reference. The thread, a conversation stored briefly by the Claude Messages API in a beta that uses the `message-threads-2026-08-12` header, records which files the conversation uses while depending on the files themselves to exist elsewhere. Every file that the conversation uses therefore has to remain available, including one that was attached many turns ago and isn't mentioned in the newest messages.